An on-call engineer at a shipping company, Tomás, has two questions about his pipelines in Dagster+. Why did last night's run fail, and have things been getting worse over time? He wants Claude to look at the evidence with him.

The Dagster+ MCP plugin, available from the Claude marketplace, gives Claude access to two kinds of Dagster+ information: run logs and Insights. According to the plugin's listing, that access helps users trace failures and spot trends, which matches both of Tomás's questions. The plugin's tools include `get_run_logs` for logs, along with metrics tools such as `get_job_metrics` and `get_deployment_metrics`. After adding Dagster+ MCP to Claude, Tomás can ask about the failed run and about longer patterns in the same conversation.